`sendVideoFrame` is the `IZoomVideoSDKVideoSender` method that the Zoom plugin's Send Raw Video example uses to pass each frame to the Zoom Video SDK on Windows. The example gives it the Y, U and V buffers, the width, the height, `ySize` (the Y plane's size) and a final `0` for rotation. It compares the returned `ZoomVideoSDKErrors` value with `ZoomVideoSDKErrors_Success` and prints any error.

```cpp
ZoomVideoSDKErrors err = m_sender->sendVideoFrame(
    yBuffer,
    uBuffer,
    vBuffer,
    m_width,
    m_height,
    ySize,
    0  // rotation
);

if (err != ZoomVideoSDKErrors_Success) {
    std::cout << "sendVideoFrame error: " << err << std::endl;
}
```